The `workspace_id` key of `ant profile set` records a target workspace in the config of an `ant` CLI profile, the named record of a Claude Platform sign-in. Setting it does not rebind credentials that were already issued.

```bash
ant profile set workspace_id wrkspc_01... --profile other-ws
```

After this command, the config for `other-ws` names the new workspace, while a token from an earlier `ant auth login` remains scoped to the workspace that it was issued for.